Diego triages security findings for a mobile app team each morning, sorting them by how serious they are. A developer has just added several home-grown checks to the automated pull request review, and Diego asks whether results from those checks will be rated on some separate scale that he has to learn.

They are rated under the guidelines he already knows. In the Claude Code Security Reviewer Action, a GitHub Action in which Claude analyzes code changes for vulnerabilities, custom categories are extra groups of checks supplied in a text file through the `custom-security-scan-instructions` input. The same HIGH/MEDIUM/LOW severity guidelines apply to them as to the default categories.

The reason lies in how the file is used: its contents are appended to the existing security audit prompt, after the default "Data Exposure" category, so the custom categories extend the default scan and share its severity guidelines.